Picture an agent whose code execution step fetches a long changelog, picks out three entries and finishes. Unless told otherwise, the Claude API still returns the nested fetch request and the page it produced. If nothing downstream reads that raw page, the nested `server_tool_use` and result block pair can be removed entirely, provided the consuming code execution call completed within the same response. The web fetch parameter responsible is `response_inclusion`, changed from its default `"full"` to `"excluded"`. It needs `web_fetch_20260318` or later, a version that Azure-hosted Microsoft Foundry deployments don't support.